**Building an agent in code that carries out tasks on its own**

A developer who wants a program to hand work to Claude and have it executed autonomously needs a way to drive an agent from code. One design is to launch the Claude Code command-line interface as a child process and exchange data with it through standard input and standard output (stdin/stdout). That subprocess architecture belongs to the Claude Agent SDK, the toolkit for programmatically creating AI agents with Claude's capabilities.